**Q: I've been reading the files of the Claude for Manufacturing `onboarding` skill. Am I right that the interview's group numbers line up with the skill's step numbers?**

Yes. The group numbers in `interview.md` match the step numbers in the skill's `SKILL.md`, so group 4 is Step 4. Three topics have reference files of their own rather than being covered in full in the interview file. The document drop, group 2, is in `document-intake.md`. Time configuration, group 4, is in `time-config.md`. Connector options are in `connector-options.md`; they are Step 12, which comes after the interview's ten groups.